**Sync automatically for github.com marketplaces**

**Sync automatically** is a setting for an organization plugin marketplace on claude.ai. For a marketplace synced from github.com, turning it on makes the marketplace sync every time someone pushes to the repository's default branch. It relies on a webhook on the repository, and Claude creates that webhook for you. The setting appears in the **Sync from GitHub** dialog in **Organization settings** when the marketplace is added.